A portfolio manager wants a per-share value for a software stock, with pessimistic, middle and optimistic outlooks, and asks what path leads from the company's accounts to that number. In Anthropic's anthropics/financial-services repository, the financial-analysis plugin's DCF (discounted cash flow) command lays out the path in its model-building step. It tells Claude to use `skill: "dcf-model"` to do six things in sequence:

1. Gather historical financials and market data.
2. Build revenue projections for Bear, Base and Bull cases.
3. Model operating expenses and free cash flow (FCF).
4. Calculate WACC, the weighted average cost of capital, using CAPM, the capital asset pricing model.
5. Discount the cash flows and calculate terminal value.
6. Bridge to equity value and an implied share price.

The repository's README notes that its agents do not make investment recommendations; outputs are staged for human sign-off.